**Given a thread object from Managed Agents on Bedrock, how can I tell whether it's the main one or was spawned by another thread?**

Check `parent_thread_id`. On a session thread object in the beta Managed Agents API on Amazon Bedrock, that field identifies the parent thread that spawned this one. For the session's primary thread it is null. A session has one primary thread and zero or more child threads, so a non-null value marks a child and tells you which thread created it. In this excerpt, the thread is the primary one:

```json
{
  "id": "sthr_011CZkZVWa6oJjw1rgXZpnBt",
  "parent_thread_id": null,
  "type": "session_thread"
}
```